**Can the Materials list include extras that the lesson never actually uses?**

No. The `k12-lesson-plan-creation` skill in anthropics/k12-teacher-skills requires the Materials list and the lesson to match in both directions. Going one way, each listed item has to be used somewhere in the lesson. Going the other, every item that any section sends students to must appear in Materials, and that applies to extensions as well as the main lesson phases. Reading matter has its own condition: anything students read is either printed in the package or named by its exact title.